A developer for an online bookstore needs an agent that reads order data to draft weekly reports. The handiest key is an administrator key that can also issue refunds and delete listings, and she reasons that it is harmless because the agent never sees the value.

Hiding the value does not reduce what the key can do. In Claude Managed Agents vaults (beta), an `environment_variable` credential gives the sandbox an opaque placeholder, and the real key is substituted into outbound requests. Those requests carry the key's full authority, so the agent can perform any action the key allows. Permissions beyond the task increase the potential damage if the agent behaves unexpectedly.

She should obtain a key scoped to just the permissions the reporting job needs, in this case reading orders, and supply that one as the credential's `secret_value`.